The AI trial in Gideon's accounts payable team has ended, and he has a one-slide summary showing hours saved. He wonders whether that is enough for the final review. Anthropic's Enterprise AI Transformation Guide recommends a post-mortem once each pilot concludes, a review that moves beyond surface metrics to understand what unfolded and why.

The review starts by examining the numbers, so Gideon's slide is a beginning. The guide adds that "anecdotal" proof points are often more informative, and it gives three examples: moments when users discovered unexpected benefits, friction points that emerged in practice, and workarounds that teams invented when the technology didn't quite fit their workflow. Gideon can gather these by asking his team what surprised them, where the work snagged and what they improvised, then presenting their answers beside the figures.